`user.interrupt`, the event that stops a thread in Claude Managed Agents (beta), behaves differently depending on the target's state. Against a child thread that is idle with the stop reason `end_turn` or `budget_reached`, it is a no-op and changes nothing. If it names a thread that has been terminated, the request returns a 400 error.